A consultancy builds document-drafting agents for architecture firms, and its clients are split between Amazon and Google clouds. A partner asks whether one agent feature is offered everywhere they work, and how mature it is.

Claude Managed Agents is supported on four platforms: the Claude API, Amazon Bedrock, Claude Platform on AWS, and Claude Models on Google Cloud (Anthropic managed). Amazon Bedrock and Claude Platform on AWS are separate entries, so AWS clients have two options. The status is beta on all four, which means choosing a different platform does not take a client out of beta.

The feature's beta header is:

```
managed-agents-2026-04-01
```

The developers should copy that value exactly, including the date at the end, and state the beta status in each client proposal.